**Q: Claude Desktop on 3P, provider set to `anthropic`. What are my login options, and what happens if I configure nothing?**

There are three credentials to pick from when `inferenceProvider` is `anthropic`:

- **Claude Console sign-in**, which applies when neither a static key nor a credential helper is configured. Each user sees **Sign in with Claude Console** on first launch.
- **Static API key**, which you set as `inferenceAnthropicApiKey` in the managed configuration.
- **Credential helper**, which you set as `inferenceCredentialHelper`, pointing to an executable that fetches a short-lived credential at runtime.

Configuring nothing therefore gives you Console sign-in. If you choose the static key, note that it ends up on every device and that any API key of a Console workspace can access files uploaded to that workspace. Create it in a workspace you use for nothing else.